A general counsel set up the `product-legal` plugin from anthropics/claude-for-legal months ago. Since then the company's appetite for risk has shifted, and he wants the setup questions asked again. A colleague, meanwhile, only needs the plugin to look again at which tools are connected. Both needs go through one command, the cold-start interview, with different flags. Running it plain starts the setup:

```
/product-legal:cold-start-interview
```

For the general counsel, the `--redo` flag re-interviews the user even though setup already ran:

```
/product-legal:cold-start-interview --redo
```

For the colleague, `--check-integrations` re-probes the connectors only and asks no interview questions:

```
/product-legal:cold-start-interview --check-integrations
```

The flags let a user choose between repeating the whole conversation and refreshing connection status alone.